**Rendering a 12-second 1080p vertical clip in QuickDesign**

A 12-second, 9:16, 1080p selfie-style clip saved as `./seg.mp4` is the example output that the QuickDesign skill uses to show multi-reference video. Three photos are attached through repeated `--reference-image` flags: a nano-banana-2 edit of the person with the product, then a side view and a top view of the product. The job runs on Seedance 2.0 R2V (reference-to-video), selected with `--provider seedance`.

```bash
quickdesign video generate --provider seedance \
  --reference-image /path/to/banana-edit.png \
  --reference-image /path/to/product-side.jpg \
  --reference-image /path/to/product-top.jpg \
  --duration 12 --aspect-ratio 9:16 --resolution 1080p \
  --prompt "@Image1 — UGC selfie. The held shoe matches @Image2 / @Image3 exactly. The woman speaks: \"...\"" \
  -o ./seg.mp4 --wait
```